For reported numbers on Claude Code to reflect what is happening across every developer's session, the cost and access data behind them has to stay accurate. Keeping that data accurate at the infrastructure level is one of the subjects taught in the on-demand claude.com webinar "How to control costs and show ROI for Claude Code on Google Cloud".